Behavior signals can point toward hypotheses worth examining in an accessibility review, though analytics clues are a different thing from direct accessibility testing. Producing such hypotheses while keeping those two kinds of evidence distinct is the job of clarity-accessibility, one of the 14 skills in the Microsoft Clarity Skills plugin that Automations.app offers in the Claude marketplace.